When speed and cost drive model choice, Claude Haiku 5.5 is rated fastest and starts from $0.10 input and $0.50 output per million tokens. Claude Sonnet 5.6 is rated fast at $2 and $10, and Claude Opus 5.6 moderate at $4 and $20. Such ratings rank models only against the current lineup, while thinking effort and the lengths of prompt and output shape actual latency. All three offer 1M context and 128K max output. So does a model with moderate latency at twice the Opus 5.6 price, $8 and $40: Claude Mythos 5.2, for verified organizations.